**A setting meant for one turn sticks around**

Raising the token limit for a single long answer on a Claude message thread (beta header `message-threads-2026-08-12`) has a side effect: the change carries into all later turns as well. That is how field changes on the SDK helper work. They send no request and they persist. Once a response exists, `system`, `tools` and fixed fields are out of reach for such changes. Go code assigns directly, as in `thread.Params.MaxTokens = ...`. C# uses `thread.Update(p => p with { ... })`, Java `thread.update(b -> ...)`, PHP `$thread->update([...])`, and the remaining SDKs `thread.update(...)`.